**Q: I assumed Claude's redshift plugin just shells out to the AWS CLI when it queries Redshift. Is that how it works?**

No. The redshift plugin in Anthropic's claude-tag-plugins GitHub repository includes a redshift-api skill, and its Amazon Redshift Data API reference has Claude call the API over raw HTTP. The CLI command `aws redshift-data <action>` wraps the same request shapes with kebab-case flags, but the AWS CLI is not available in that runtime. Claude also doesn't compute the request signature itself. It sends the `Authorization` header as a placeholder, and the runtime replaces that value with a real AWS request signature:

```
Content-Type: application/x-amz-json-1.1
X-Amz-Target: RedshiftData.<Action>
Authorization: placeholder    # the runtime replaces this with a real AWS request signature
```